For bringing Sumo Logic observability into Claude Code, the Claude plugin marketplace has a dedicated listing marked "Anthropic verified". The address of that listing is claude.com/marketplace/plugins/sumologic-mcp, where the final part of the path, `sumologic-mcp`, identifies the entry. The plugin shown on that page goes by the name Sumo Logic.